**Troubleshooting organization invites in the Anthropic TypeScript SDK (beta)**

Organization invites are handled by `client.beta.organization.invites`, where `client` is an SDK client. The resource has four methods: `create`, `retrieve`, `list` and `delete`. Code copied from neighboring organization resources can assume more than that.

**Problem: the code calls `invites.update`.**
The invites resource has no `update` method. A single invite can be read with `retrieve(inviteID)` or deleted with `delete(inviteID)`. A new one is made with `client.beta.organization.invites.create({ ...params })`, which sends `POST /v1/organizations/invites` and returns a `BetaOrganizationInvite`.

**Problem: the code calls `invites.archive`.**
The `archive` method belongs to federation issuers, federation rules and service accounts, which in turn have no `delete`. Invites, like external storage, have `delete` and no `archive`. Switch to `client.beta.organization.invites.delete(inviteID)`.

**Problem: a parameters object follows the invite ID.**
The signatures of `retrieve` and `delete` list the invite ID alone:

```ts
await client.beta.organization.invites.retrieve(inviteID); // GET /v1/organizations/invites/{invite_id}
await client.beta.organization.invites.delete(inviteID);   // DELETE /v1/organizations/invites/{invite_id}
```

A `{ ...params }` object goes to `create` and `list`.

**Problem: a type annotation does not match the result.**
`create` and `retrieve` each return a `BetaOrganizationInvite`, while `delete` returns an `InviteDeleteResponse`, a name with no `Beta` prefix. `client.beta.organization.invites.list({ ...params })` sends `GET /v1/organizations/invites` and returns a `BetaOrganizationInvitesPage`, whose name ends in `Page` with no `Cursor` after it.